**Q: Porting a Terraform config from the Claude API over to Managed Agents on Amazon Bedrock. Do I only edit the provider block?**

The provider block changes, and the resources need a review too. For Claude Managed Agents on Amazon Bedrock, the `anthropics/anthropic` provider (in beta) takes three arguments, shown here with variables you declare:

```hcl
provider "anthropic" {
  platform       = "bedrock"
  aws_region     = var.aws_region
  aws_account_id = var.aws_account_id
}
```

Remove `organization_id`, which the Claude API required but Bedrock leaves out. Next, go through the configuration, because only the provider's Amazon Bedrock types may be used with `platform = "bedrock"`. Run Terraform as an IAM role rather than an IAM user, and unset `AWS_BEARER_TOKEN_BEDROCK` beforehand, or the provider stops.